Agent Skills, the open standard that Anthropic published so that skills can be portable across tools and platforms, involved parties outside the company. In "The Complete Guide to Building Skills for Claude," Anthropic said it had been collaborating with members of the ecosystem on the standard, and it described itself as excited by early adoption.